Usage numbers for a journaling companion look inflated: the messages counted from the agent's feed outnumber what people actually typed. A second oddity turns up in testing, when one stop request leaves no trace in the feed.

Both follow from how Claude Managed Agents echoes client-sent events. For `user.message` and `user.interrupt`, the `processed_at` field is `null` while the event is queued behind earlier ones, and holds an ISO 8601 timestamp once the agent processes it. The same event therefore appears on the session stream twice, once in each state. Count only the processed copy, as in this TypeScript check:

```ts
if (event.type === 'user.message' && event.processed_at != null) messageCount++
```

The missing stop request is the exception. A `user.interrupt` sent while the session is paused at its budget is accepted and ignored, and it never appears on the stream at all, so code must not wait for its echo.